# What to log, and when to stop, in a Managed Agents run (C#)

An operator following a Claude Managed Agents session (beta) wants to see what the agent said, which errors occurred and how the turn ended. The C# event stream reports each of these with its own type, and only two of the types can end the loop.

| Event type | What to log | Stops the loop? |
|---|---|---|
| `BetaManagedAgentsAgentMessageEvent` | `Text` of each text block | No |
| `BetaManagedAgentsSessionErrorEvent` | `error.Error.Type.Raw()` | No |
| `BetaManagedAgentsSessionStatusIdleEvent` | Stop reason and `StopDetails` | Yes, unless the stop reason requires action |
| `BetaManagedAgentsSessionStatusTerminatedEvent` | The termination | Yes |

Agent text is pulled out with `message.Content.Select(b => b.Value).OfType<BetaManagedAgentsTextBlock>()`.

An error event is recorded and reading continues. Should the session give up, it says so afterward with an idle or terminated event.

```csharp
case BetaManagedAgentsSessionErrorEvent error:
    Console.Error.WriteLine($"Session error: {error.Error.Type.Raw()}");
    break;
case BetaManagedAgentsSessionStatusIdleEvent idle:
    Console.WriteLine($"Idle: {idle.StopReason.Type.Raw()} {idle.StopDetails}");
    done = idle.StopReason.Value is not BetaManagedAgentsSessionRequiresAction;
    break;
case BetaManagedAgentsSessionStatusTerminatedEvent:
    done = true;
    break;
```

`StopDetails` belongs in the log because a refusal can show up there. An idle event whose reason is `BetaManagedAgentsSessionRequiresAction` leaves `done` false, and the loop goes on.

One outcome has no event at all: the stream may close before either ending arrives. The turn is then unfinished, so logging "complete" would be wrong. A check after the loop catches it:

```csharp
if (!done) throw new IOException("The stream ended before the turn did; reconnect.");
```

The client reconnects in that situation and does not send the user message again.